A baker shaping loaves at five in the morning wants to think through next week's menu with Claude, but her fingers are covered in dough and she can't type or scroll through a written answer. Claude's voice mode fits this moment. It lets her hold a complete spoken conversation: she says her question aloud instead of typing a prompt, and she listens to Claude's voice response instead of reading it. That makes Claude easier to use when her hands are busy but her mind isn't.

Later, with clean hands, she may want to paste a supplier's URL. She doesn't need a new chat, because she can switch between text and voice within the same conversation, and the earlier context carries over. Voice mode is available on the Free, Pro, Max, Ultra, Team, and Enterprise plans.